**PgBouncer and operator-written connection strings fail differently**

PgBouncer in transaction mode, Azure's built-in one included, can end sessions permanently when self-hosted Claude Managed Agents moves to 0.20.0. Change how your servers connect before you upgrade to prevent that. Connection strings that you wrote yourself carry a separate risk: certain forms stop the server from starting, so check them as well. A deployment can have both setups and then needs both pieces of work.